**The Claude Academy listing call in the Admin API**

`GET /v1/organizations/academy/enrollments` is the call in Claude Platform's Admin API that lists Claude Academy enrollments. Each enrollment it returns describes how one member stands in one course. Two conditions decide what is listed: the enrollment belongs to a current member, and it counts toward your organization. Because a member can hold at most one enrollment in any given course, the same member and course never have two enrollment records.